**Q: Honestly, some of our internal policies contradict each other. If they're all loaded as skills, what does Claude do when it's writing a spec and two of them collide?**

The example `spec.md` in Claude Academy's AI-native SDLC playbook shows such a case, produced by a prompt that tells Claude to describe where it cannot satisfy contradicting policies. The spec covers an insurer's claims status feature. The `portal-ux` skill says every status shows a date, while the `brand-voice` skill says never to state a payment date as a commitment.

In that example, Claude lists the clash under areas of concern, states that it cannot satisfy both skills as written, proposes the label "Estimated date", and names compliance as the owner. The product owner then resolves the concern with that owner before engineering sees the spec.